**Q: I'm new to this. What exactly is a "service account" in the Claude API? I assumed it was a bundle of permissions for a bot.**

It is an identity rather than a permission bundle. In the Claude API, a service account is a named non-human identity within the caller's organization, such as one called `ci-deploy-bot`. It is a pure identity: a name plus an organization.

Authorization lives on whatever references the service account, namely federation rules. To understand what a workload acting as `ci-deploy-bot` is authorized to do, look at the federation rules that reference it.

Those references also matter at cleanup time. The Claude API rejects a request to archive a service account with HTTP 400 while any live (non-archived) federation rule still targets it.